**Alpine and musl-based Linux support in Claude Code**

Alpine and musl-based Linux distributions became supported platforms in Claude Code 1.0.73, released on August 11, 2025. The support carried one condition: it required a separate installation of ripgrep, the search tool. Users adopting that release on Alpine or on another musl-based distribution therefore had to install ripgrep themselves in addition to Claude Code.